**Can I just read `content[1]` instead of `content[0]`?**

*Since thinking showed up in my Claude API responses, the first block isn't the answer anymore. Bumping the index seems like the quickest patch.*

Skip index-based access. A response that includes thinking begins with a `thinking` block, which has no `text` field, and that is why `content[0]` fails. But some responses have no thinking block at all: with adaptive thinking, Claude skips it on requests that it can answer directly. A fixed position can't suit both shapes.

Select blocks by `type` and read the answer from the `text` ones. In Python:

```python
answer = "".join(
    block.text for block in response.content if block.type == "text"
)
```

This works whether or not a `thinking` block comes first.